Automatic retries suit only some of the errored requests in a Claude batch. One that failed validation has to be corrected first, whereas every other error type is treated as a server error and can safely be sent again. The Message Batches API marks validation failures with `"invalid_request_error"` in `result.result.error.error.type`. This TypeScript SDK loop sorts the IDs, with `client` as the SDK client and `messageBatch` as the created batch.

```typescript
const fix: string[] = [];
const retry: string[] = [];
for await (const result of await client.messages.batches.results(
  messageBatch.id,
)) {
  if (result.result.type !== "errored") continue;
  if (result.result.error.error.type === "invalid_request_error") {
    fix.push(result.custom_id);
  } else {
    retry.push(result.custom_id);
  }
}
```